**GitHub, GitLab and Bitbucket from a Claude Code cloud session**

Fetching a file from raw.githubusercontent.com, calling api.bitbucket.org or contacting registry.gitlab.com is permitted by the network settings of a new Claude Code cloud environment. So is traffic to github.com, api.github.com, codeload.github.com, gist.github.com, npm.pkg.github.com, gitlab.com and bitbucket.org. All of them sit among the version control entries of the default allowed domains, which take effect with **Allow package managers** checked under **Limited** access. The unified HIPAA configuration has network access rules of its own to consult.